**A `session.updated` event arrives with `budget` set to `null`**

Someone watching events from a Claude Managed Agents (beta) session may see work that was halted at the spend cap start again, along with a `session.updated` event that carries `budget` as `null`. That is the result of removing the cap, a step that can't be reversed for the session. In Python, the removal is this update:

```python
unbudgeted_session = client.beta.sessions.update(session.id, budget=None)
```

Reading `unbudgeted_session.budget` afterward gives `None`, the Python counterpart of the `null` in the event.